# Design note: why `slab/` and `media/` behave differently in an EFS bucket

In an Amazon S3 bucket used as customer-owned storage for Enterprise Frontier Safeguards (EFS, in beta), two prefixes share one deletion path but differ in how their object versions are protected.

**Shared path.** On Claude Platform, Anthropic deletes objects under both prefixes with the maintenance role, one of the IAM roles on the bucket. Because of versioning, such a delete leaves the old version behind a delete marker until the lifecycle rules remove it. For `slab/` there's an added condition: the object is deleted only when all of its contents have passed their retention period.

**Where they differ.**

| | `slab/` | `media/` |
| --- | --- | --- |
| Policy guard | `NobodyHardDeletesSlabVersions` denies `s3:DeleteObjectVersion` to every person and role, Anthropic's too | No comparable statement |
| Permanent version deletes | Lifecycle rules only, while versioning is on and the statement is kept | The media-erasure role can also do it |

Other prefixes lack the guard as well. The transcripts and review roles can permanently delete Transcripts, Safety Cases, summaries, and Safety Notices. Your team's responses are beyond their reach.

**Untracked media.** An interrupted or repeated write can strand objects under `media/` that Anthropic has stopped tracking. They remain encrypted. A monthly cleanup searches for them without a guarantee of removal, and the setup files have no lifecycle rule that deletes them.

**Rejected ways to even things out.** Turning on S3 Object Lock to protect the unguarded prefixes, or adding an expiry or archive rule to sweep up stray media, causes the bucket to fail **Test setup** and Anthropic's daily check. `ReviewExpiryDays` is the only permitted way to change the lifecycle rules.